Advisor, a server-side tool currently in beta on the Claude API, brings a second model into a single request. The executor model, which is faster and costs less, generates the response. The advisor model, which has higher intelligence, supplies strategic guidance while that generation is under way. The pairing comes with a condition: the advisor has to be at least as capable as the executor, or the API returns `400 invalid_request_error`. One valid combination is `claude-sonnet-5` as the executor with `claude-opus-5-5` as the advisor.